How do you stop the proxy in a Claude Enterprise MCP tunnel stack from reaching more of your network than its routes call for? Out of the box, its reachable addresses are the default private ranges. To guard against server-side request forgery, work out the tightest IPv4 ranges that include every server you route to, and supply those in place of the defaults. In the Helm `values.yaml`, they go in `allowed_ips`, a list nested in an `upstream` key that you add beside `routes`.